Priya maintains a mobile backend on GitLab and clones everything over SSH. She wants Claude Code to open her merge request and keep working on failing checks, and she assumes that an SSH remote means none of her tokens are involved.

That assumption is wrong for Claude Code's `/ship` and `/steward` commands. `/ship` opens a pull request (a merge request on GitLab), reviews it, and starts a watch, which is Claude's ongoing work on checks and comments. `/steward` skips the review. On GitLab, Bitbucket, and Azure DevOps, where both commands need Claude Code v2.1.348 or later, Claude Code reads and writes through the host's web API. It can send that API the token or password that git keeps for the repository's HTTPS address, or Priya's `glab` token. An SSH remote doesn't prevent this, except in a limited watch.